**Less loop code for streams and long lists**

A freelance developer building a terminal chat client in Go has written her own helpers for stepping through streamed replies and through results that arrive page by page. She would like to delete them.

The Anthropic Go SDK has a built-in option. Version 1.79.0 (2026-10-07) added `All()` iterators to SSE streams and to auto-pagers. SSE stands for server-sent events, the format in which streamed responses arrive, and an auto-pager walks through a paginated list. On 1.79.0 or later she calls `All()` on the stream or the auto-pager and iterates over what it yields.

One later change affects her event handling. Version 1.83.0 (2026-10-20) made the client yield server-sent events with unrecognized event names. From that version on, her loop can receive an event whose name the SDK does not recognize, so it needs a fallback case.